# Scoping the work: three teams, three Claude Opus versions, one move to Claude Fable 5.2

A company has three Messages API applications to migrate. The amount of work depends on the starting model, because the extra-step groups accumulate.

**Common base.** The path from Claude Opus 4.8 is the Claude Opus 5 checklist with `claude-opus-4-8` as the model ID being replaced, plus the changes specific to Claude Opus 4.8. One of those is the caching floor: Claude Fable 5.2 caches prompts from 512 tokens, against 1,024 on Claude Opus 4.8. Short prompts can start creating cache entries with no code change, so prompts near the minimum get reviewed.

**Older models add every group that includes them.**

| Team | Starting model | Extra groups | Beta headers to remove |
|---|---|---|---|
| Search | Claude Opus 4.7 | 4.7 or earlier | Any context-window header |
| Reports | Claude Opus 4.5 | 4.7, 4.6 and 4.5 or earlier | The above, plus `effort-2025-11-24`, `interleaved-thinking-2025-05-14` and `fine-grained-tool-streaming-2025-05-14` |
| Archive | Claude Opus 4.1 | All four | The above, plus `token-efficient-tools-2025-02-19` and `output-128k-2025-02-19` |

The Reports team cannot skip the "4.7 or earlier" and "4.6 or earlier" groups just because a group carries its own version number. Both it and the Archive team also turn on fine-grained streaming per user-defined tool where needed, once that header is gone.

**Tickets among those only the Archive team gets.** Code from Claude Opus 4.1 or earlier has to handle two stop reasons, the values that say why a response ended: `refusal` and `model_context_window_exceeded`. The team also reviews its prompts against Anthropic's prompting best practices.